**Q: We already have plenty of proxies and gateways sitting in front of MCP servers. Why would anyone form a working group for interceptors?**

Having so many of them is the reason. The Model Context Protocol (MCP) ecosystem has been growing a sprawling set of sidecars, proxies, and gateways that handle cross-cutting concerns, and most of them can't be reused elsewhere and don't interoperate with each other. The MCP Interceptors Working Group calls this an M × N integration problem. The group was formed to address it by standardizing how context operations get intercepted, validated, and transformed, through specification extensions and reference implementations that define the interceptor as a new MCP primitive. Its initial charter is dated 2026-04-21.